**Advisor and `output_config.effort` after an upstream rejection**

The advisor tool and the `output_config.effort` field each stay out of Claude Code's requests for a different scope once the upstream behind an LLM gateway refuses them. After a rejection of the advisor tool type or the advisor's `anthropic-beta` value, requests to the same base URL omit it, and the `/advisor` command is unavailable. After a rejection of `output_config.effort` or its `anthropic-beta` value, requests for the same model omit them. In both cases the omission lasts until Claude Code exits.